How far a stock has moved since the year began is measured against the Dec 31 closing price in an earnings preview produced by the earnings-preview-beta skill, which belongs to the S&P Global plugin in the anthropics/financial-services repository. The calculation is (current price − Dec 31 close) / Dec 31 close, and it is worked out from S&P Capital IQ daily prices. In the report template's appendix, this result is the row named "YTD Return — [TICKER]", where YTD stands for year to date.